Can I treat the output of IP Legal's patent check as a freedom-to-operate opinion before we ship a feature?

No. The skill you mean is `fto-triage`, part of the IP Legal plugin in the Claude marketplace, and FTO stands for freedom to operate. It gives a structured first look at potentially blocking patents, and its description says directly that it is "not an FTO opinion." Running it on your feature is still the intended use, because the skill is for when a product, process or feature is being evaluated for blocking patents. What it returns is triage, the initial look only.